A Model Context Protocol (MCP) client does not receive a notification type on its long-lived listen stream unless it asked for that type. Version 2026-07-28 of the specification states this at the MUST NOT level: a server is forbidden to deliver notification types that the client has not explicitly requested. For anyone writing a server, the list to check before sending is the `SubscriptionFilter` that the client passed as `notifications` in its `subscriptions/listen` request.